The identity server used by an online chess academy publishes its public signing keys at a reachable web address, but it serves no standard configuration document at its issuer URL. The developer needs Anthropic to find those keys so that the game-commentary service can reach the Claude API.

In Workload Identity Federation, a federation issuer's JWKS source controls how Anthropic obtains the public keys that verify JWT signatures. There are three modes:

- `discovery`, the default, suits any provider that serves `/.well-known/openid-configuration` at its issuer URL.
- `explicit_url` points directly at a JWKS endpoint.
- `inline` uploads the key set, for issuers that are not reachable from the public internet, such as a private Kubernetes cluster.

The academy should choose `explicit_url` and enter its key address. Since Anthropic fetches that URL, it must be `https`, on port 443, with a public DNS hostname that resolves to public IP addresses.